**Q: Concrete examples of what Claude Code does once MCP servers are hooked up?**

With Model Context Protocol (MCP) servers connected, Claude Code can handle requests like these:

- **Issue trackers:** "Add the feature described in JIRA issue ENG-4521 and create a PR on GitHub."
- **Monitoring:** check Sentry and Statsig for usage of the feature in ENG-4521.
- **Databases:** find the emails of 10 random users of that feature in a PostgreSQL database.
- **Designs:** update a standard email template from new Figma designs posted in Slack.
- **Workflows:** create Gmail drafts inviting those 10 users to a feedback session.

MCP is the open source standard that gives Claude Code access to your tools, databases, and APIs, so each request depends on having the relevant servers connected first.